**Textbook passage: three ways to go beyond the default hill-climb report**

The default `report.html` of a `/claude-api hillclimb` flow (from the claude-api skill) covers one flow whose files follow the standard layout. Needs outside that case fall into three kinds, and each has its own mechanism.

*More flows.* When several hill-climbs proceed in parallel, each child directory of `.claude/hillclimb/` has a report of its own. The command `build-report.mjs --index .claude/hillclimb/` generates an `index.html` that links to all of them. The flag belongs to the full viewer, `build-report.mjs`.

*Different data.* An eval run directory may have another shape than the one the builder expects. The full viewer accepts it through an adapter, usually a few dozen lines that follow the skill's report schema. The adapter builds `Turn[]` out of the raw content blocks, derives `RepResult.perf` from `usage`, and declares which metrics exist. The developer passes it straight to `render()`. This route is also specific to the full viewer.

*More views.* A user may ask for something the report lacks. With the lite builder, `build-report-lite.mjs`, that could be a chart, the round's diff shown on the page, or a dashboard. The answer is an additional page placed beside `report.html`, following the schema's part titled "Pages beyond `report.html`". The original report is never replaced, and the extra page is built on request only.

A short test sorts most cases. If the reports exist but are scattered across flows, use `--index`. If the runs are stored in an unfamiliar layout, write an adapter. If the data renders correctly and someone asks for another presentation of it, add a page next to the report.